**Gathering diagnostics for a Claude Code support ticket**

Someone who has tried the common fixes for a Claude Code installation or authentication issue without success can generate a diagnostic report and attach it to a support ticket. The place where the report is generated matters: it should be an ordinary shell prompt, outside any running Claude session. The command that prints this report is `claude doctor`.